Protocol Errors are the first of two error reporting mechanisms that tools use under the specification text in SEP-1303, a Model Context Protocol (MCP) proposal created 2025-08-05. They are standard JSON-RPC errors, meant for issues like unknown tools and server errors. The second mechanism, Tool Execution Errors, is reported in tool results instead. Since SEP-1303 is a Final proposal preserved as a historical record, the current MCP specification holds the authoritative wording.